Cache-read share is the fraction of prompt tokens that a run reads from the prompt cache. In Anthropic's long triage runs on Claude Sonnet 5 (August 19, 2026), it was 95% with no context lifecycle lever, 85% with the prune and 85% with context editing. The prune's figure also breaks down by request position: 89% of prompt tokens were read from the cache on the first request after a task boundary, and 81% on the other requests. All of these runs had prompt caching and input trimming (image resizing and tool search) on.